**Which of the old MCP Steering groups were slated to become Working Groups?**

The suggested migration path in SEP-1302 (created 2025-08-05), which formalized groups in Model Context Protocol (MCP) governance, assigned Working Group status to these Steering groups:

- all official SDK groups
- Registry
- Documentation
- Inspector
- Server Identity
- Agents, for Long Running / Async Tool Calls, with an open question about adding an Agents Interest Group on top
- Governance, or retirement if no more work remained

A Working Group in this model pushes specific solutions forward by producing deliverables. The list was a suggestion for each group to confirm after approval, and the Final SEP does not reflect later changes.